A corporate secretary needs the board's compensation committee to approve three related items without calling a meeting. She wants the document to look like every other consent the company has signed, and one director may have a conflict on one item.

The `/written-consent` skill covers this job. It belongs to the corporate-legal (Corporate Counsel) plugin in Anthropic's GitHub repository anthropics/claude-for-legal. It drafts a unanimous written consent of a board or a committee in the company's house format, using a precedent search of the consents repository, where prior consents are kept. The skill handles multi-resolution consents, director conflict flags, state-law notice requirements and signatory tracking. It also carries a built-in scope warning for major one-off actions. Like every output of the plugin, the result is a draft for attorney review, which a lawyer verifies before deciding.